**Q: We turned off a customer's EFS key through the data controls API. They're asking whether they can destroy it in Google Cloud. What do I tell them?**

Tell them to keep it working. This applies to Enterprise Frontier Safeguards (EFS, in beta) on Claude Models on Google Cloud (Google managed) when an end customer holds their own key and bucket, which you manage on their user profile through the beta data controls API.

After you replace, remove, or turn off a key or bucket with that API, its holder must keep it working in Google Cloud, because Anthropic still needs it for the data already stored. Anthropic's EFS guidance on keeping an old key or bucket working says for how long.